Chloé copied her "add" function to make a "take out" function for the automation accounts in her fintech team's Anthropic organization. The copy still passes the account's ID as the string argument, and a reviewer flagged the line.

The reviewer was right. In the Anthropic Go SDK, the beta method `client.Beta.Organization.ServiceAccounts.Workspaces.Remove` takes the workspace ID as its positional string, unlike `Workspaces.List` and `Workspaces.Add`, whose positional argument is the service account ID. Both IDs are plain Go strings, so the type alone does not reveal the swap.

```go
var params anthropic.BetaOrganizationServiceAccountWorkspaceRemoveParams // fill in
res, err := client.Beta.Organization.ServiceAccounts.Workspaces.Remove(ctx, workspaceID, params)
```

The method calls DELETE /v1/organizations/service_accounts/{service_account_id}/workspaces/{workspace_id} and returns `*anthropic.BetaOrganizationServiceAccountWorkspaceRemoveResponse` with an `error`. `client` is the SDK client and `ctx` is a `context.Context`.